After a refactor, a hotel concierge chatbot's Claude API costs jumped because repeated prompt content stopped being reused. The developer has been dumping back-to-back request bodies into files and comparing thousands of lines by eye, without finding what changed.

Cache diagnostics is meant for this job. Prompt caching hits only when a request's prefix exactly matches one cached earlier, so the useful question is where two requests first differ. With cache diagnostics, the API compares consecutive requests and reports where the prompt prefix diverged, showing which part of the prompt is responsible.

That handles many steps of manual prompt cache troubleshooting automatically. If the report points, say, to a timestamp the refactor inserted before the `cache_control` breakpoint, the fix is to move the timestamp after the last block that stays identical across requests.